The console of a self-hosted Claude Managed Agents server shows a session in the browser, updates as the agent works and lets you message the agent. With the Docker Compose stack running the mock sign-in provider, open `http://127.0.0.1:8400/` in a browser on the same machine. Click **Continue with SSO** and choose **alice**, the demo administrator. Then select **Sessions** in the sidebar and pick your session.